A gateway that Noor wrote for her company's internal apps rejects any conversation entry whose speaker is neither the user nor the assistant. A colleague reports that it blocks a valid request.

The colleague is right. In the Claude Messages API, an entry in the `messages` array can have the `role` `user`, `assistant` or `system`. The allowed content differs by role. User and assistant messages take `MessageContentParam` content, the type whose array form holds content blocks such as `container_upload` and tool results. The `content` of a `system`-role message is narrower: a string or an array of text blocks. Noor's validator should accept the third role and apply that tighter check to it.

```json
[
  {"role": "user", "content": "Hello, Claude"},
  {"role": "assistant", "content": "Hi, how can I help?"},
  {"role": "system", "content": "Answer in short sentences."}
]
```